**Q: What counts as a "remote session" in Anthropic's Compliance API, and how do I list them?**

A: Remote sessions are Cowork sessions that run in Anthropic-managed cloud environments. The List remote sessions endpoint returns them:

```
GET /v1/compliance/apps/sessions/remote
```

The listing spans the organizations that the key may read, which is the same scope used for listing local sessions at `GET /v1/compliance/apps/sessions/local`. To read the transcript of one remote session, the Compliance API offers `GET /v1/compliance/apps/sessions/remote/{claude_remote_session_id}/messages`, where `claude_remote_session_id` identifies the session.